**Storage is tight. If a chat carried on in a cloud session, can I keep the later record and discard the earlier one?**

Keep both. For Claude in Chrome exports through the Compliance API, a chat can continue in a remote session, but the remote session isn't guaranteed to contain the whole chat, and the chat isn't guaranteed to contain the whole session. Each can hold content that the other lacks.

They also arrive by different routes. Chats in the unified Claude experience come from the chat endpoints, while side panel conversations that ran as Cowork sessions in the cloud come from the remote session endpoints with `product_surface` `cowork_remote`. The session endpoints are limited to Claude Enterprise organizations. Leave any deduplication between chats and remote sessions out of your pipeline, even when their text overlaps.